Claude Tag can keep answering in a Slack workspace or channel after an admin has switched off the level above it. This happens when the lower level has been set to On in its own right. An Enterprise organization that launched setup for a single workspace is in this position, because that launch gives the workspace its own On setting. To stop Claude Tag in such a place, turn off the switch of that scope itself: `Enable Claude Tag in this workspace` or `Enable Claude Tag in this channel`.